Three stubborn cases keep failing in the eval for a Claude-powered wedding-seating planner. The coding agent running the improvement loop could drop them, or quietly run past the agreed spend to try more fixes.

Neither is allowed. Each round of eval hill-climbing follows four steps: analyze, apply, run, record. Two rules are non-negotiable in every round. First, only the train split's transcripts are ever read. Train is the set of cases whose transcripts inform changes; the test set is scored each round but never opened by the analyzer that proposes them. Second, neither the eval set nor the budget changes without going back to the user. If the three cases seem flawed, or more rounds look worthwhile, the agent asks the developer and waits for approval. Until then the cases stay in and the budget stands.